**Reference card: which ID goes first in Python memory calls**

Scope: the Python SDK methods under `client.beta.memory_stores.memories` for Claude Managed Agents memory stores, the persistent collections of text files (memories) that agents use across sessions. Memory stores are in public beta. The SDK sends `agent-memory-2026-07-22` automatically; adding `managed-agents-2026-04-01` to the same request returns a 400.

| Method | First positional argument | Store ID passed as | Default `view` |
| --- | --- | --- | --- |
| `list` | Store ID | First argument | `"basic"` |
| `create` | Store ID | First argument | |
| `retrieve` | Memory ID | `memory_store_id=` | `"full"` |
| `update` | Memory ID | `memory_store_id=` | |

For writes, the argument order follows from how each operation finds its target. `create` makes a memory that does not exist yet, so it names the store and addresses the new file by `path`. `update` mutates a memory that already exists and addresses it by its `mem_...` ID, with the store moved to a keyword.

Creating a memory and then relocating it shows both shapes back to back. Here `store` is an existing memory store:

```python
mem = client.beta.memory_stores.memories.create(
    store.id,                                  # store ID first
    path="/preferences/formatting.md",
    content="Always use tabs, not spaces.",
)

client.beta.memory_stores.memories.update(
    mem.id,                                    # memory ID first
    memory_store_id=store.id,
    path="/archive/2026_q1_formatting.md",
)
```

The `mem.id` returned by the first call is the handle for the second.

Reads divide the same way, and they also differ in what comes back. `list(store.id, ...)` returns metadata only until you pass `view="full"`, which adds `content` to each item. `retrieve(memory_id, memory_store_id=store.id)` includes the content with no extra argument, so `view` is a setting you will mainly use on list endpoints.